**Q: My understanding is that the Claude Security plugin doesn't brute-force every pair and triple of config options. Correct?**

A: Correct. The configuration interaction audit, stage 3 of the attack-surface-analysis skill in the Claude Security plugin for Claude Code, analyzes only connected combinations. Options count as connected where the code itself links them, for example through a predicate that references both. Each connection is recorded with the code that makes it.

Triples are a conditional step. The audit escalates from a pair to a triple only when analyzing the pair exposes a third option term in the same guard condition, and never by blind enumeration.